`SDKControlInterruptResponse`, the receipt that `interrupt()` resolves with in the TypeScript Agent SDK on Claude Code v2.1.205 or later, is what an app uses to decide whether to resend anything. Its `still_queued` array holds the UUIDs of user messages pending at the interrupt. A listed message that isn't cancelled enters the conversation whether or not it gets a response, so sending it again delivers it to Claude twice.